Halfway through registering a GitHub App by hand on his university's self-hosted GitHub, Marcus reaches the field asking where events should be delivered. Nothing in the Claude form shows him an address, and he considers guessing one.

No address exists yet. In the manual setup that connects GitHub Enterprise Server (GHES) to Claude Code (Team and Enterprise plans), Claude generates the app's webhook URL at the moment the connection is saved. Marcus fills in the form and clicks **Add configuration**. Next he opens the new connection's **More options** menu, chooses **Copy webhook URL**, and pastes the result into the app's webhook settings on the GHES instance. The webhook secret on the GHES side must be the same one he typed into the Claude form, so he keeps that value handy for both places.